**How the agent knows where its memories are**

The session's system prompt describes the memory location to the agent, in self-hosted Claude Managed Agents sessions with attached stores. That location is fixed by the store's name, with no setting to override it, and matches what a cloud session would use. A store named "User Preferences", for instance, shows up at `/mnt/memory/user-preferences/`. On self-hosted infrastructure, the component that downloads the store to this path after claiming the session is the SDK's `EnvironmentWorker`, available in Python, TypeScript and Go.